**The network cuts out halfway through a streamed reply**

Part of a Claude API response has streamed in, and then the connection is lost. What your code sees varies by SDK:

- **Java:** an `AnthropicIoException` is thrown.
- **Ruby:** an `APIConnectionError` is raised.
- **Rust:** the stream returns `StreamError::Connection(error)`.
- **Go:** `err` is not `nil`, yet it isn't a `*anthropic.Error`.
- **PHP:** you get the HTTP client's own exception or no exception at all, because the SDK defines no class for this case.

PHP code should therefore verify that a `message_stop` event arrived instead of waiting for an SDK exception.